The `"default"` value of `fallbacks` doesn't guarantee a retry in server-side fallback, the Claude API beta that resends refused requests to another model. The refusal's category might have no recommended model that you can access, and then the response remains a refusal. If the requested model has permitted fallback models, try listing them by name in `fallbacks`. Separately, certain refusal categories are excluded altogether, and server-side fallback never retries those.